**Q: When Anthropic releases a new Claude model, does Praxis AI have to take its teaching assistants offline to upgrade?**

According to CEO David James Clarke IV, it does not. Praxis AI uses Claude in Amazon Bedrock, and Clarke said in Anthropic's case study: "When new Claude models launch, we can seamlessly switch to them in Bedrock with zero downtime." He also explained why the timing matters to an education company. AI improvements directly affect student outcomes, he said, which makes day-one access to Claude's latest capabilities invaluable. The case study describes immediate access to new Claude models as something Amazon Bedrock guarantees.